**We're making an office seating dashboard on Zoom Workspaces. It shows who has which desk, lets a manager assign or clear desks, charts hot desk use and displays QR codes. What do we request?**

The granular-scopes reference in the Zoom plugin (Anthropic's knowledge-work-plugins repository) maps those features like this:

- Get a desk assignment: `workspace:read:assignment` or `workspace:read:assignment:admin`
- Set a desk assignment: `workspace:write:assignment:admin`
- Delete a desk assignment: `workspace:delete:assignment:admin`
- Get a location's hot desk usage: `workspace:read:usage` or `workspace:read:usage:admin`
- Get a workspace QR code: `workspace:read:qr:admin`

Reading an assignment and reading hot desk usage have plain forms. Setting or deleting an assignment and fetching a QR code appear only with `:admin`.